**Decision guide: unexpected results from a TRES Finance rollup rule**

A rollup rule in TRES Finance claims the sub-transactions that match its filters. These cases draw on the tres-rollup-review skill of the TRES Finance plugin for Claude Code.

*If a discovery group is being taken as a rule's match count:* discovery in the tres-rollup-rules skill groups only at the (wallet, asset, direction) level and does not apply the full filter combination. The exact count comes from `subTransactionRollupRulePreview`, which runs the engine's real `query_sub_transactions`. A rule that matches nothing must not be created.

*If expected sub-transactions are missing:* wallet, asset key, `platform` and `balanceFactor` must all match. Already-rolled-up, derived, locked and synced sub-transactions are excluded. Optional fields can narrow the set further: `method_ids`, `min_amount`/`max_amount`, `subtx_type`, `sender_identifier`/`recipient_identifier` and `original_sender_prefix`/`original_recipient_prefix`.

*If directions look reversed:* `balance_factor` of `+1` means INFLOW and `-1` means OUTFLOW. The skill warns that a mix-up makes every direction check backwards.

*If a rule shows `startDate` "0001-01-01" or `endDate` "9999-12-31":* these are sentinels that may not parse, so leave that bound out. Unbounded dates are normal and preferred, and they are not a finding.

*If the question is what an existing rule produced:* `typeId` is not a rule filter. `type_id` holds the rule's id only alongside the rollup types, and it means something else entirely on other types, so pair them:

```graphql
type_In: ["rollup","rollup_fee"], typeId: "<rule_id>"
```

*If an on-chain hash is needed as evidence:* sub-select `tx { identifier }`. The hash is never `typeId`.